A request can succeed even though the model never received a thinking block included in it. With Claude Fable 5.2 and Claude Mythos 5.2, this happens when the sender is neither the account that generated the block nor an account linked to it. The API removes the block first and then processes the request without failing it. This behavior of the two models is known as account-bound thinking.